**Q: The CourtListener plugin for Claude only covers court opinions, right?**

No, its coverage is wider than that. According to its Claude marketplace listing, the CourtListener plugin gives Claude access to five kinds of material: millions of U.S. court opinions, PACER dockets, judge profiles, oral arguments and citation data. A docket is the record of filings and proceedings in a case, so that category goes beyond the written opinions themselves. All of this comes through CourtListener, the legal research platform run by Free Law Project, which also builds and operates the plugin.